**Q: Claude Office add-in straight to Vertex AI. What do I set up, which manifest keys, which region?**

On the `vertex` path of the `claude-for-msft-365-install` plugin's direct cloud setup, the Claude Office add-in calls Google Vertex AI directly. The thing you provision is a Google OAuth client. Four keys go into the add-in's manifest:

- `gcp_project_id`
- `gcp_region`
- `google_client_id`
- `google_client_secret`

The region has to be one with Claude model quota, which is typically `us-east5`. The setup wizard has Claude confirm both the GCP project ID and that region with the admin before the OAuth client is created.